**Q: Can I send `"served_version_id": "latest"` to Update Plugin so it picks up the newest one?**

No, `latest` is not an accepted value. The Update Plugin endpoint of the Claude Enterprise Plugins API needs a concrete version ID, a string prefixed `pluginver_`, in the body parameter `served_version_id`. That version is served to members and pinned. The Plugin itself is identified in the URL, `POST /v1/organizations/plugins/{plugin_id}`, where the `plugin_id` path parameter is an ID prefixed `plugin_`, such as `plugin_01JyHfbRkZvD1gW7oTqXc3Ne`. The body looks like this:

```json
{
  "served_version_id": "pluginver_01KaZmQpRsTuVwXyZ2b4c6d8"
}
```